`All()` is a method of `BetaToolRunner`, the Anthropic Go SDK type that runs the loop between Claude and your tools. It iterates over each message in the conversation, yielding a message and an error. The blocks in `message.Content` can be told apart with a type switch on `block.AsAny()`. Here `runner` comes from `client.Beta.Messages.NewToolRunner` and `ctx` is a context.

```go
for message, err := range runner.All(ctx) {
	if err != nil {
		log.Fatal(err)
	}
	for _, block := range message.Content {
		switch b := block.AsAny().(type) {
		case anthropic.BetaTextBlock:
			fmt.Println("[assistant]:", b.Text)
		case anthropic.BetaToolUseBlock:
			fmt.Printf("[tool call]: %s(%v)\n", b.Name, b.Input)
		}
	}
}
```